An issue tracker exposed through the Model Context Protocol (MCP) can answer a broad search with a long list of tickets, and a self-hosted Claude Managed Agents deployment stores as much as 8 MiB of that output. Operators who want a smaller stored amount have a control for it. The change is made in the MCP server settings, where reducing `mcp.max_result_bytes` cuts down how much of the tool result is stored.